**Why an Agent SDK hook's `allow` can be overridden**

A tool call may be refused in the Claude Agent SDK even though one of your `PreToolUse` callbacks returned `allow`. This occurs when another hook on that call returned something else, because `allow` is the weakest of the four decisions. Going upward, `ask` overrides `allow`, `defer` overrides `ask`, and `deny` overrides `defer`, so a single `deny` outranks all the rest. Python and TypeScript hooks share this ranking, which is the priority order for conflicting `permissionDecision` values.